Legal advice and legal conclusions are out of scope for the estate-and-tax-brief skill in Anthropic's Claude for Financial Advisors plugin. The skill compares a household's estate plan with its actual account titling and beneficiaries, then flags discrepancies for the advisor and, where appropriate, the household's estate attorney to evaluate. Claude is told never to state that a mismatch is legally deficient and never to recommend a specific fix.